**With Claude Tag locked in read-only mode, can people still add or remove channels by hand?**

The direct routes are mostly closed. While read-only mode is on, setting a channel up in claude.ai's administrative settings is refused. Removing a channel from Claude Tag is refused too, with one exception: it is allowed when the channel has a setting that stops the API from removing it.

Deleting the channel in Slack is treated differently. That action is allowed, and it also removes the channel from Claude Tag. A channel can therefore leave Claude Tag through a Slack deletion even though the mode is on. These rules are part of the Claude Tag API beta, which only Claude Enterprise organizations can use.